To tell a discerning Claude API search agent from one that always searches, an eval has to include prompts where searching is the wrong move. If every case rewards a search, the indiscriminate agent scores perfectly and nothing in the results reveals the flaw. Adding the should-not cases alongside the should cases gives the eval what Claude Platform's eval health checklist terms both-directions coverage.